**I made my own git worktree and launched a Claude Code background session inside it. If I delete the session, is my worktree wiped too? I've heard agent view removes worktrees.**

Your worktree is left alone. The removal you heard about applies to a worktree that Claude created for the session: agent view, the research-preview screen you open with `claude agents`, deletes that kind along with its uncommitted changes.

A worktree that you created yourself and started the session from is handled differently. It stays on disk when the session is deleted, and the route makes no difference: pressing `Ctrl+X` twice on the row in agent view and running `claude rm <id>` both leave it in place. Keeping or removing it afterward is up to you.